**Q: I'm new to this. I imported my chats from Claude for Government Web into Claude Desktop and found a chat called "Not imported:". What is it?**

It means that a chat or project was too large to import and was left out. Claude for Government release 2026.11.10.1 changed the import this way on Claude Desktop 4.29.0 or later: an oversized chat or project is skipped instead of failing the whole import, and a "Not imported:" chat tells you to contact your administrator.

Administrators can see how many items were skipped through the Compliance API. Its `user.web_data_export_completed` activity counts them in the `left_out_conversations_and_projects_too_large` field.